**How to start using the Swift LSP plugin for Claude Code**

The Swift LSP plugin brings Swift code intelligence to Claude Code by way of SourceKit-LSP, a language server for Swift. With the plugin added to Claude Code, getting it working takes an installed copy of Swift and a project to open.

**Step 1: Install Swift.** The route depends on the operating system. A developer on macOS installs Swift via Xcode. A developer on Linux gets it from swift.org.

**Step 2: Skip any separate language server install.** SourceKit-LSP ships as part of the Swift toolchain. Once Swift is on the system, the server is there too, and nothing further has to be installed to obtain it.

**Step 3: Open a Swift project.** Any Swift project can be opened. Projects built with Swift Package Manager are among those the plugin works with.

**Step 4: Work with .swift files.** No manual start is needed, because the language server activates automatically when the developer works with .swift files. From then on it provides code assistance during development.

**What becomes available.** For .swift files, the plugin enables features such as these:

- code completion
- jump-to-definition
- find references
- real-time diagnostics

As an example, a developer on Linux would install Swift from swift.org, open a Swift project and begin working on one of its .swift files. SourceKit-LSP, already present through the toolchain, would activate at that point without being launched by hand.